**Q: I'm entering bucket details to connect customer-owned storage, and we already have a bucket serving Enterprise Frontier Safeguards on Amazon Bedrock. Should I just enter that one?**

Don't. The Amazon S3 bucket that you set up as customer-owned storage for Enterprise Frontier Safeguards (EFS, in beta), where a workspace's Sealed Safety Data is kept in your own cloud account, shouldn't also be the bucket for EFS on Amazon Bedrock. Create a separate bucket, along with its KMS key and IAM roles.

Choose a fresh name for it too. When the setup file creates the bucket, the name shouldn't be one that a bucket of yours already uses.